Claude Code may refuse an API key, an earlier login, or the output of an `apiKeyHelper` credential command as a sign-in because the machine's managed configuration sends users to a cloud gateway. Sessions are exempt from that gateway sign-in when the host app provides the provider, as with Claude Desktop on 3P, or when an environment variable such as `CLAUDE_CODE_USE_BEDROCK` selects a cloud provider. The refusal occurs when a managed source on the machine contains `"forceLoginMethod": "gateway"`.